**I heard Claude Code wipes old data after `cleanupPeriodDays`. So my auto memories expire if I leave a project alone for a while, right?**

They don't. The `cleanupPeriodDays` retention period governs old session transcripts, which Claude Code deletes once the period passes. The memory files in the auto memory directory are excluded from that retention sweep.

Both the `MEMORY.md` index and the topic files, which each hold one of the notes Claude saved, stay until you or Claude edits or deletes them. If you want a memory gone, remove it yourself: the files on your machine are plain markdown that you can edit or delete at any time, and `/memory` lets you browse and open them from within a session.